The date suffix on a Claude API beta name records the day that the beta was released. Names for these experimental features typically end in `YYYY-MM-DD`, read as year, then month, then day. Applying that reading, `agent-memory-2026-07-22` belongs to a beta released on July 22, 2026. Likewise `context-management-2025-06-27`, the name for the context editing beta, points to a release on June 27, 2025. The suffix is sent as part of the name in the `anthropic-beta` header.